**Q: Claude Opus 5.6 is cheaper per token than Claude Opus 4.5, so I can just swap the price in my cost spreadsheet and keep the token numbers, right?**

The token numbers need updating too. Compared with Claude Opus 4.6, 4.5 and 4.1, the tokenizer in Claude Opus 5.6 can turn the same text into up to about 35 percent more tokens.

Add headroom in three places: your cost estimates, your compaction triggers (compaction is in beta), and `max_tokens` (`maxTokens` in the Java and PHP SDKs, `MaxTokens` in C# and Go). If your application estimates token counts on the client side, compare those estimates with what the platform's token counting feature reports for Claude Opus 5.6.